When estimating how fast a multi-turn Claude API conversation fills the context window, earlier turns' thinking has to be included if the model retains it, since retained blocks count like ordinary input tokens. Retention is the default for these Mythos models: Claude Mythos 5.2, Claude Mythos 5.1, Claude Mythos 5 and Claude Mythos Preview. It is also the default for these Fable models: Claude Fable 5.2, Claude Fable 5.1 and Claude Fable 5.